An `ant` CLI profile signed in with nothing but the `org:admin` scope is limited to administration of a Claude Console organization. It can't call Claude, and it can't run your usual commands. A profile created for organization webhooks is the typical case, because its sign-in passes `--scope "org:admin"` instead of the `--admin` flag, which adds `org:admin` to the scopes a sign-in already requests.

```bash
ant auth login --profile webhooks --scope "org:admin"
```